**50,000 tokens: the lowest compaction point**

The smallest context size at which an operator can make a turn compact its history on a self-hosted Claude Managed Agents server is `50000` tokens. If the operator configures nothing, compaction happens once the context reaches about 90% of the model's context window. A custom threshold is chosen model by model and is allowed only for models that support compaction. It is written as a token count, under the model's ID, in the file-only setting `compaction.triggers`.